As its first step, the launch-review skill of the product-legal plugin (in Anthropic's claude-for-legal repository) tells Claude to load the plugin's configuration file:

```
~/.claude/plugins/config/claude-for-legal/product-legal/CLAUDE.md
```

If the file still holds placeholders, Claude is told to stop. Otherwise four sections are read: `## Review framework` gives the categories to check, `## Risk calibration` says what blocks and what is only FYI at this company, `## Launch review process` sets the output format, and `## Escalation` says when to route an issue up.